**Connecting GitHub for cloud sessions without quick setup**

The browser is where developers connect GitHub for Claude Code cloud sessions when their Claude Enterprise organization is under the unified HIPAA configuration, the setting for organizations that handle protected health information under a BAA with Anthropic. They go that way because the configuration switches quick setup off, and enabling cloud sessions doesn't bring it back. A developer who tries the quick setup command will notice that `/web-setup` is unavailable.